Planning a translation agency's Go service, an engineer sketches four separate requests per job: pick the agent, pick the sandbox, switch on a tool setting, attach the glossary. Claude Managed Agents accepts all four in one request. With the Anthropic Go SDK, `client.Beta.Sessions.New` sets the agent, the environment, async tools and mounted files together.

```go
session, err := client.Beta.Sessions.New(ctx, anthropic.BetaSessionNewParams{
    Agent: anthropic.BetaSessionNewParamsAgentUnion{
        OfString: anthropic.String(agent.ID),
    },
    EnvironmentID: environment.ID,
    AsyncTools: anthropic.BetaManagedAgentsSessionAsyncToolsParamsUnion{
        OfEnabled: &anthropic.BetaManagedAgentsSessionAsyncToolsEnabledParams{},
    },
    Resources: []anthropic.BetaSessionNewParamsResourceUnion{{
        OfFile: &anthropic.BetaManagedAgentsFileResourceParams{
            FileID:    file.ID,
            MountPath: anthropic.String("/glossary.csv"),
        },
    }},
})
if err != nil {
    panic(err)
}
```

`AsyncTools` is a union, and its `OfEnabled` variant, holding an empty struct, turns async tools on. The agent has to exist already: it is created once during setup, outside the request path, and its stored ID is reused. The glossary's `file.ID` comes from an earlier `client.Beta.Files.Upload`.